A translation agency runs its document pipeline on Claude Opus 4.5 in two places: one deployment on a platform Anthropic operates and another on a platform run by a partner. The lead developer, who has tuned the `output_config.effort` setting for this model, wants to put a single migration deadline on the roadmap. One date may not cover both. Claude Opus 4.5 is deprecated on Anthropic-operated platforms, and Anthropic's model deprecations listing gives the retirement date and the recommended replacement for those. Partner-operated platforms decide their own retirement schedules, so the second deployment's date has to come from that partner. When the agency moves to another model, it should also revisit effort, the setting for how many tokens Claude spends, since the default level differs by model.